Whether you use Claude Code through the VS Code extension, in the Code tab of the Claude Desktop app, or from the Claude Code CLI, you can extend it with plugins that run JavaScript or TypeScript handlers inside Claude Code when events happen. These plugins are called mods, and each of those three environments is one where mods work.